The roster check in the payroll-prep skill, part of Anthropic's Small Business plugin, gives Claude two situations to flag. The first is someone who was paid last period but is absent now, which the skill reads as either a termination nobody recorded or a missing timesheet. The second is someone new who has no hire record, and here the skill's rule is "Never pay a person who is not on the roster."